# Design note: readable Claude Code picker rows on Microsoft Foundry and Amazon Bedrock

**Context.** One group runs Claude Code on Microsoft Foundry, and another reaches Opus 4.7 through a Bedrock custom model ARN. Both should see clear labels in the `/model` picker and keep the features their models support.

**Constraint.** Foundry users choose their own deployment names, so Claude Code never recognizes a pinned ID on Foundry. A `modelOverrides` mapping doesn't change that, and the row shows the deployment name by default.

**Decision.** Each pinned model gets companion environment variables, formed by adding `_NAME`, `_DESCRIPTION`, or `_SUPPORTED_CAPABILITIES` to the pinning variable. The Bedrock group uses:

```bash
export ANTHROPIC_DEFAULT_OPUS_MODEL='arn:aws:bedrock:us-east-1:123456789012:custom-model/abc'
export ANTHROPIC_DEFAULT_OPUS_MODEL_NAME='Opus via Bedrock'
export ANTHROPIC_DEFAULT_OPUS_MODEL_DESCRIPTION='Opus 4.7 routed through a Bedrock custom endpoint'
export ANTHROPIC_DEFAULT_OPUS_MODEL_SUPPORTED_CAPABILITIES='effort,xhigh_effort,max_effort,thinking,adaptive_thinking,interleaved_thinking'
```

The Foundry group sets the same variables, with its deployment name as the pinned value and its own name and description text. Without `_DESCRIPTION`, the Opus row's description begins `Custom Opus model`. The suffixes extend to `ANTHROPIC_DEFAULT_SONNET_MODEL`, `ANTHROPIC_DEFAULT_HAIKU_MODEL`, `ANTHROPIC_DEFAULT_FABLE_MODEL`, and `ANTHROPIC_CUSTOM_MODEL_OPTION`.

**Capability values.** The list is comma-separated and should name what the model actually supports. Three values concern effort: `effort` turns on effort levels and `/effort`, while `xhigh_effort` and `max_effort` add the `xhigh` and `max` levels. Three concern thinking: `thinking` is extended thinking, `adaptive_thinking` allocates thinking dynamically by task complexity, and `interleaved_thinking` allows thinking between tool calls.

**Scope.** All three companion variables take effect on third-party providers such as Bedrock, Foundry, and Google Cloud's Agent Platform. If a group later points `ANTHROPIC_BASE_URL` at an LLM gateway, the `_NAME` and `_DESCRIPTION` variables take effect there too.